**Session-level status is too coarse for my multiagent setup on Claude Managed Agents. Can I follow each thread separately, including what the threads send each other?**

You can, with two groups of events. Status transitions for a thread arrive as `session.thread_status_running`, `session.thread_status_idle`, `session.thread_status_rescheduled` and `session.thread_status_terminated`. The idle one carries a `stop_reason` that explains why the thread stopped.

Messages between threads have their own pair. `agent.thread_message_sent` includes `to_session_thread_id`, naming the destination thread, and `agent.thread_message_received` includes `from_session_thread_id`, naming the sender.

Thread status events are mostly seen in multiagent sessions, with one exception: the primary thread of a single-agent session also emits `session.thread_status_idle` when it pauses at the session budget. Seeing that event does not prove that subagents exist.